**Orchestrator identity and runner VM deletion with the self-hosted Agent Proxy**

The orchestrator, used for on-demand Claude Code self-hosted runners, needs an identity that sessions can't use when it is part of a self-hosted Agent Proxy deployment (public beta). Runner cleanup has a related limit. If a runner's start script deletes its VM, each runner should be able to delete only its own VM. Where the cloud can't enforce that scope, delete finished VMs from outside the runner.